**Is there any way to change tools, instructions or effort mid-conversation on the Claude API without paying to rebuild the prompt cache?**

Yes. Move the change out of the top-level request and into a system message inside `messages[]`, after the cached prefix. Availability differs for each kind, so check your model three times:

- **System prompt:** a `{"role": "system", "content": "..."}` message needs no beta header on supported models.
- **Tools:** `tool_addition` / `tool_removal` blocks require the beta `mid-conversation-tool-changes-2026-07-01` or `inline-tools-2026-09-15`.
- **Effort:** a system message carrying `output_config` requires the beta `mid-conversation-output-config-2026-07-01`.

Claude Opus 5.6 supports all three forms. Claude Opus 4.8, Claude Fable 5 and Claude Mythos 5 support the tool and system-prompt forms but not the effort form.